**The example PreToolUse hook**

The PreToolUse example in the plugin-dev hook-development skill is a prompt-based Claude Code hook with the matcher "Write|Edit". It checks file write safety in four areas, namely system paths, credentials, path traversal and sensitive content, and asks for 'approve' or 'deny' in return:

```json
{
  "PreToolUse": [
    {
      "matcher": "Write|Edit",
      "hooks": [
        {
          "type": "prompt",
          "prompt": "Validate file write safety. Check: system paths, credentials, path traversal, sensitive content. Return 'approve' or 'deny'."
        }
      ]
    }
  ]
}
```